The /setup-zoom-mcp workflow in the partner-built Zoom plugin begins by classifying the user's goal. Step 1 instructs Claude: "Determine whether the goal is deterministic automation, AI tool orchestration, or a hybrid." This classification comes ahead of the remaining four steps, which cover the Zoom MCP surface, REST API responsibilities, constraints and a proof of concept.